`limit` is an optional numeric query parameter on List Workspace Members, the beta Claude API endpoint at `GET /v1/organizations/workspaces/{workspace_id}/members`. It controls how many items come back on each page of results. The minimum is `1`, the maximum is `1000`, and a request that omits it uses the default of `20`.

```
GET /v1/organizations/workspaces/{workspace_id}/members?limit=100
```

The request above asks for 100 members per page.